A 409 response with error type `invalid_request_error`, stating that a project "cannot be deleted as it has chats attached to it. Delete or detach all chats, and try deleting the project again.", means a classic project still holds at least one chat. Classic projects are the claude.ai projects that bundle chats. Claude Enterprise organizations see this response from the Compliance API's Delete project endpoint.